The chief marketing officer of a software company suspects that buyers now ask AI tools for recommendations. He wants to know how his brand fares in those answers and whether work on it leads to sales.

AirOps addresses both questions. It is among the marketing and creative tools that Anthropic added to Claude Marketplace, its catalog of partner tools and services, in an announcement dated November 4, 2026. Anthropic says that AirOps provides an agentic platform, meaning one built around AI agents, for AI search strategy, content and multichannel execution.

For his first question, AirOps helps marketing teams analyze brand performance in AI search. For his second, it helps them tie results to pipeline and revenue. If it suits his team, he can request to buy from the AirOps listing on Claude Marketplace.